A Claude Tag Bundle can grant Claude two levels of GitHub access, and an update states each level as a complete list rather than as individual additions. Read-only access goes in `read_only_repositories`, where newly added entries are written as `owner/repo`, such as `acme/docs`. Write access goes in `repositories`, using the same forms that a read returns. The API ignores ordering and capitalization in both lists, and either field may be omitted. These are the body parameters of the Claude API's beta Update Bundle Repositories endpoint.